Enterprise Frontier Safeguards (EFS) has a platform setup for Claude models on Google Cloud (Google managed). In this setup, a platform is a company that serves Claude to its own customers, called end customers, from a Google Cloud project. Once EFS is on, the prompts and responses that are retained go to a Cloud Storage bucket inside the platform's own project. EFS is a beta feature, and Google Cloud's name for that stage is Preview.